How Claude Code engineers get the most out of the agent is the topic of one Code with Claude session, which promises to walk through the workflows those engineers use. The pitch sets two ways of working with an AI against each other, babysitting and orchestrating, and urges a move from the first to the second. On claude.com, this session appears under the title "Stop babysitting your agents."